**Making repeat calls move the job forward**

If a tool restarted from the beginning on every call, a job longer than four minutes would never get past its first stretch in the Claude app, whose web and desktop versions allow a remote MCP server four minutes per tool call. A `send_invoices` tool, for instance, needs to continue with the invoices it hasn't sent yet when Claude calls it a second time. The rule for tools split over several calls is to skip finished work.